A telecom's data pipeline wraps all outbound calls in a general-purpose HTTP library that retries any 5xx response. One call to Anthropic's Compliance API returns 500 on every attempt until the retries run out, delaying the rest of the batch.

The response headers say whether retrying can help. When a failure is deterministic, a Compliance API 500 carries `x-should-retry: false`, and the request fails identically on every attempt. The Anthropic SDK honors this header automatically. A generic retry library that retries every 5xx must be configured to suppress retries when the header is `false`. A Python check for 500 responses:

```python
def retry_500(status, headers):
    return status == 500 and headers.get("x-should-retry") != "false"
```

A 500 without that header is transient and can be retried with exponential backoff. For the deterministic case, the pipeline should record the `request-id` response header, which belongs in any escalation to support.